# The Research Agent in Anthropic's Claude Agent SDK Cookbook

Anthropic's claude-cookbooks repository on GitHub contains a folder named `claude_agent_sdk`, a collection of recipes for building agents with the Claude Agent SDK. The recipes range from core SDK fundamentals to multi-agent orchestration and production deployment. One of the agents in that folder is a research agent, and its design is documented in `research_agent/architecture_diagram.md`.

## Structure

The architecture is simple. A user talks to one component, labeled Research Agent, and that agent calls a set of tools. No second agent appears in the design, and the user has no direct link to the tools, so the Research Agent sits between the two.

The tool set has two members:

- **WebSearch**, the search tool.
- **Read**, which reads files and images. Its label in the diagram is "Read Files/Images".

## Behavior over time

A second diagram in the same file, titled "Communication Flow Diagram", shows how the three participants (User, Agent and Tools) exchange messages. The exchange opens when the user sends a query to the agent. The agent then enters a loop labeled "Until Complete". On each pass it thinks, a step drawn as a message from the agent to itself. It next sends a search or read request to its tools, and the tools send back results. The diagram sets no fixed number of passes, and the loop repeats until the task is complete. Once the loop ends, the agent returns an answer to the user.